**My understanding is that PwC wants to take its Claude Code work beyond the US. Is that right, and how far?**

Yes, according to PwC partner Ussama Baggili. When Anthropic asked him what was next for Claude Code at the firm, he said the idea was becoming global. He presented the rest as an open question rather than a finished plan: "How do we take this across all of our offerings for our 400,000 people and repeat the success we are witnessing in the US?" The scope he named was every PwC offering and the firm's 400,000 people, with the US results as the thing to reproduce.